A manufacturer's IT manager wants to charge each plant for its share of Claude use and to learn what portion runs as batch jobs. The company has a Claude Enterprise organization on a seat-based plan, and two limits of the Usage and Cost Analytics API shape what she can get.

First, a Claude Enterprise organization can't split reports by API key, workspace or service tier. Per-key reads, per-workspace reads and the batch-share read (which depends on `service_tier`) don't apply, so neither the plant-by-workspace breakdown nor the batch portion is available from these reports. Grouping by `model` is not among the excluded splits.

Second, on a seat-based plan, both `GET /v1/organizations/analytics/usage` and `GET /v1/organizations/analytics/cost` reflect usage credits only. She should label the totals as usage-credit figures when she presents them.